For a farming co-op's status page, a developer wants a line showing where the crop-advice agent's model requests are served. The plan is to look up the workspace's default geography once, on the day the agent is created in Claude Managed Agents, and store it beside the agent ID. The agent's `model` is just `"claude-opus-5-6"`.

That stored value can go stale. When an agent has no `inference_geo`, the setting that pins its serving geography, each model request follows the workspace's default inference geo at the time that request is served. Nothing is captured at creation, so requests served after the default changes follow the new default.

For a fixed answer, the developer sets a pin of `"us"` or `"global"`:

```json
{"id": "claude-opus-5-6", "inference_geo": "us"}
```

The pin must be allowed by the workspace's `allowed_inference_geos`, and it cannot change during a session.